**Q: I'm new to this. For Claude Code and Cowork, how is "Not covered" different from "Not available"? They sound like the same thing.**

They differ in whether the feature can be used. In a Claude Enterprise organization with the HIPAA configuration applied (the setting that brings local Claude Code and Cowork sessions under the Business Associate Agreement, or BAA), coverage takes one of three values.

"Covered" means the BAA applies, so members can process protected health information (PHI) with the feature. "Not covered" means members can use the feature, either right away or after an Owner turns it on, but the BAA doesn't apply and PHI has to stay out of it. "Not available" means the feature can't be used while the HIPAA configuration is applied, so the coverage question never comes up.